The **Offline access** setting, found on an app's **Permissions** tab, affects two steps of signing in with Claude (Beta Service) when it is turned off. Refreshes can be rejected with `invalid_client`. Code exchanges are rejected with `unauthorized_client` if the person had already approved a request containing `offline_access`. Both problems are reversible: once the setting is on again, refresh tokens that were still valid work, and the app can resend an authorization code that hasn't expired.